A Zoom OAuth request that lacks its Client ID or secret fails with error 4706, and the credentials must be added to the header or request params. An invalid client produces 4702 or 4704, where the Client ID and Client Secret should be verified. An empty token yields 4700, so the Authorization header needs checking for a valid token. A disabled app returns 4717, and the developer is directed to Zoom support. These pairings of code and remedy come from the Zoom plugin's zoom-oauth skill in anthropics/knowledge-work-plugins.